**`advisor_tool_result` blocks in multi-turn history**

`advisor_tool_result` is the response block that carries the outcome of a consultation made with the Claude API advisor tool (beta `advisor-tool-2026-03-01`), which lets the request's model consult an advisor model. These blocks are part of `response.content`, and they belong in the conversation history. For the next turn, append the full `response.content` back to `messages`, with every `advisor_tool_result` block left in. The whole content list goes back, not a selection of its blocks.